# Onboarding memo: who manages workspaces on Claude Platform on AWS

Welcome to the team. This memo covers how workspaces get created and maintained on Claude Platform on AWS, where access is controlled by AWS IAM and every API route maps to an action with the prefix `aws-external-anthropic`.

**Where changes can be made.** A workspace can be created, updated or archived in three places. The Admin API is one of them, and the AWS Console is another. The Claude Console is the third, but those operations are available there only to someone who holds the Admin role.

**What the build system is allowed to do.** Our CI/CD role provisions workspaces and has no reason to call a model. Its policy allows exactly five actions, all on `Resource: "*"`:

- `aws-external-anthropic:CreateWorkspace`
- `aws-external-anthropic:GetWorkspace`
- `aws-external-anthropic:ListWorkspaces`
- `aws-external-anthropic:UpdateWorkspace`
- `aws-external-anthropic:ArchiveWorkspace`

None of the five is an inference permission, so this policy gives the role no way to run a model call.

**A habit to unlearn.** You may be tempted to replace that asterisk with the ARN (Amazon Resource Name) of one workspace. Do not do so for `CreateWorkspace` or `ListWorkspaces`. Both operations are account-scoped, meaning that they act on the account as a whole, and naming a workspace ARN on them has no effect. Their resource has to be `"*"`.

**Where to read further.** Two AWS manuals answer the general AWS questions. For how an IAM policy is written and how it is evaluated, use the [AWS IAM User Guide](https://docs.aws.amazon.com/IAM/latest/UserGuide/introduction.html). For setting up audit logging, use the [AWS CloudTrail User Guide](https://docs.aws.amazon.com/awscloudtrail/latest/userguide/).